**Q: Can I turn off web search in Claude Desktop only for Code and leave it alone everywhere else? And is there a way to switch off memory outside Code?**

Both became possible in Claude Desktop v19.9903.0 (2026-12-10) through `disabledBuiltinTools`, the managed configuration key that lists built-in tools to turn off. That release allowed an entry for `WebSearch` or `WebFetch` to be an object with two fields, `tool` and `surfaces`. The `tool` field names the tool, and `surfaces` scopes the entry so that it covers only Code, or everything except Code. For your case, write a `WebSearch` object that covers only Code. The object form was introduced for those two web tools.

Memory uses a different entry in the same key. As of that release, adding `mcp__memory` turned off Claude's memory outside Code.